**My state issues a mobile driver's license and it's official, so surely Claude's verification takes that?**

It doesn't. Digital or mobile IDs, mobile driver's licenses included, are not acceptable for identity verification on Claude. The process calls for the original, physical, government-issued photo ID, so use the physical license instead.

Three other categories are also excluded:

- **Reproductions:** photocopies, screenshots, scans, or photos of a photo
- **Non-government IDs:** student IDs, employee badges, library cards, bank cards
- **Temporary paper IDs**

A physical passport or national identity card is an alternative if you have no physical license, as long as it's legible, undamaged and not expired.